A recycling app sorts phone photos into categories like glass, paper and cans. After moving from Claude Haiku 4.5 to Claude Opus 5.6, it uses far more input tokens for each photo, though the pictures are unchanged.

The cause is the resolution tier. Claude 4.7 and later models are high-resolution and allow up to 4,784 visual tokens (28×28-pixel patches) for an image, while all other models are standard and allow 1,568. The same image can use up to roughly three times more visual tokens on the high-resolution tier. A 2000x1500 px photo costs 1,564 tokens on standard and 3,888 on high-resolution.

The extra fidelity serves computer use, screenshot understanding and dense documents. If sorting bottles doesn't need it, the app should downsample photos before sending them; at 1000x1000 px each costs 1,296 tokens. Resizing before upload also minimizes latency and simplifies coordinate-based workflows.